If a Java program for Claude in Amazon Bedrock (`bedrock-mantle`) ignores the environment variables you exported, check how its backend is built. The Java SDK reads the environment only when asked to. The method that asks also brings in the default AWS Region provider chain, which checks the AWS config file and EC2 instance metadata too. Import `com.anthropic.bedrock.backends.BedrockMantleBackend` and pass the result to the client builder as `.backend(BedrockMantleBackend.fromEnv())`.